**Thinking done, text cut short**

"Write a 20,000-word guide to SQL indexes." Sent to `claude-opus-5-6` with `max_tokens=32768`, that prompt can run out of room. In one example, the model completes its `thinking` block and stops partway into a `text` block. The finished `thinking` block lands in `content`, the fragment "An ind" lands in `incomplete_content`, and `stop_reason` and `stop_details.type` both read `"max_tokens"`. A token of type `available` comes back in `stop_details.resumption`. That combination is a paused response from Resumable Messages, a Claude API beta.

```json
"stop_reason": "max_tokens",
"stop_details": {
  "type": "max_tokens",
  "resumption": { "type": "available", "token": "Er0BCkYIBxgC..." }
}
```